Getting more out of allocated rate limit capacity often means optimizing particular prompts or a feature like prompt caching, guided by the organization's historical Claude API usage. The same history supports alerts, ongoing checks on product performance, and tests of whether a system change made things better. Claude Console organizations can draw this data from the Usage and Cost API, which has legacy status.